**Why a tool's text blocks may not reach Claude**

Suppose a TypeScript custom tool in the Claude Agent SDK returns a text summary, a chart image and a JSON object of values, and Claude receives the JSON and the image but no summary. This is the expected outcome. After a successful `tool()` handler call, the result's text blocks are replaced by the JSON, while its image and resource blocks are kept. The replacement is triggered by setting a non-empty `structuredContent` object, the optional field that sits next to `content` on the result.